`next_message` advances the Ruby SDK's tool runner by one step. The tool runner is the beta Claude API helper that executes tools and manages the conversation. When `next_message` returns, that turn's assistant message and tool result are already in the history. Between steps, `feed_messages` injects follow-up messages (it takes a splat, not an array), and `runner.params.update(...)` edits request parameters in place.

```ruby
message = runner.next_message
puts message.content

runner.feed_messages({role: "user", content: "Also check Boston."})
runner.params.update(max_tokens: 2048)

runner.run_until_finished
```